Send the ID every time, then verify that it was sent. Those two habits turn a created profile into attributed traffic on the Claude API, where Anthropic tells an end customer's requests apart by the opaque ID attached to them. Each request that you make for a customer of your product needs the ID belonging to that customer's profile, and setup includes checking that end customers' requests carry one. The value in question is the user profile ID.